The Zoom plugin is a partner-built Claude plugin for planning, building and debugging Zoom integrations, kept in Anthropic's knowledge-work-plugins GitHub repository. Its Android architecture guide for the Zoom Meeting SDK describes a model with four layers. They are the app UI layer, the meeting orchestration layer, the SDK facade layer and the backend signing service. The guide is the file `partner-built/zoom-plugin/skills/meeting-sdk/android/concepts/architecture.md`.